# Comparing controls: what each one covers for web search and web fetch

On a self-hosted Claude Managed Agents server, `web_search` and `web_fetch` let agents search the web and read pages through the inference provider. Several controls appear to restrict this activity, but they act on different things.

| Control | Effect on web tools | Gap |
| --- | --- | --- |
| Sandbox network rules | None | The provider runs each search and fetch outside your sandboxes |
| `web_tools.allowed_domains` | Limits every agent to the listed domains and their subdomains | Queries still go to the search service |
| `web_tools.blocked_domains` | Blocks the listed domains for every agent | Queries still go to the search service, and it can't be combined with allowed domains |
| Permission policies | Can require approval before an agent searches or fetches | An approved call still runs through the provider |

The sandbox row surprises many operators. Network rules govern traffic from a sandbox, but a search or fetch never starts there, so tightening those rules changes nothing for either tool.

The two domain lists are alternatives, and a server uses at most one of them. Both address which sites agents read. Neither one filters the wording of a query, which reaches the search service regardless of the list.

When the requirement is that search queries and URLs stay under your control, none of these controls meets it while the built-in tools are in use. Give agents web access through your own MCP server instead.